**Why does my accepted-risk alert fire when nobody accepted anything?**

*My SIEM rule on Compliance API Activity Feed data is just `status == "accepted_risk"` for `org_security_control_attestation_updated`. I assumed that status always means a person made the call.*

It doesn't. An automatic Security posture change keeps the attestation's `status`. When an attestation ends on its own (`lapsed`), the activity can still say `accepted_risk`, yet it is not an acceptance. Filter out automatic changes by actor type:

```sql
type == "org_security_control_attestation_updated"
AND status == "accepted_risk"
AND actor.type != "system_actor"
```

Do the same in a rule matching `control_failed`, the status for a control attested as Failed. There too, a `system_actor` activity is not a person's attestation.